A leaked key for Claude in Microsoft Foundry gives outsiders the ability to make Claude requests through your Foundry resource, so it must stay out of version control and out of public view. In normal use the key travels one of two ways. You can provide it to the Anthropic SDK, or you can set it in an HTTP header, where Foundry accepts the name `api-key` as well as `x-api-key`.